**To cap Claude calls at 20 seconds in PHP I'd pass `timeout: 20000`, since timeouts are in milliseconds, right?**

No, that would be 20,000 seconds. The `timeout` request option in the Anthropic PHP SDK is measured in seconds, so the value you want is `20`. If you leave it unset, non-streaming requests time out after 10 minutes.

Set it on the client for all requests, or pass it to an individual call:

```php
use Anthropic\Messages\Model;
use Anthropic\RequestOptions;

// Default for all requests
$client = new Client(requestOptions: RequestOptions::with(timeout: 20));

// This request only
$result = $client->messages->create(
    maxTokens: 1024,
    messages: [['role' => 'user', 'content' => 'Hello, Claude']],
    model: Model::CLAUDE_OPUS_5_6,
    requestOptions: RequestOptions::with(timeout: 60),
);
```

Timeouts are among the errors that the SDK retries by default, up to two times.